Most tickets in a help-desk triage bot are sorted quickly, but now and then one hangs long enough that an agent gives up and handles it by hand. The developer plans a general speedup of every Claude API call and hopes the stragglers improve too.

That plan may miss the problem. The typical wait and the slow tail, meaning the few slowest tasks, respond to different latency levers. When the complaint is slow outliers, the first step is to find out why the slow tasks are slow.

Two unbilled sources let the developer begin. The application's timing logs, with per-call timestamps and `usage` objects rolled up per ticket, show which tickets ran long. The request-building code and agent loop show how many calls a ticket makes and what happens between them. Only with a cause identified does the developer pick a change aimed at the tail.